**URL policy scope and the two controls that extend it**

The URL policy in the browser toolset (beta, Anthropic Python and TypeScript SDKs) examines the URL of a `navigate` call and nothing more. Clicked links, form submissions, redirects, and images or scripts on an allowed page never pass through it. Use egress rules on the browser's container to block the hosts that the policy would refuse. A driver with request interception can check those requests too, in its request hook. A hook registered through Playwright's `context.route`, however, doesn't see WebSocket handshakes, service-worker requests or redirect hops.